# Questions from a team testing an MCP server in Claude Desktop on mixed machines

**Our developers use different operating systems. Can everyone test in Claude Desktop?**
They can if they run macOS, Windows, or Linux, the three platforms on which Claude Desktop is available.

**Is Claude Desktop the only way to run against our server?**
No. Many Model Context Protocol (MCP) clients exist, and Claude Desktop is one of them. Integration testing should happen in your target MCP client, whichever that is.

**Where does each person find the log files?**
Linux users look in `~/.config/Claude/logs`. On a Mac, the folder is `~/Library/Logs/Claude`. Windows machines keep the files in `%APPDATA%\Claude\logs`.

**How does someone confirm the state of the server from inside the app?**
The plus icon in the chat input is the starting point. After clicking it, locate the server under **Connectors** or **Plugins**.

**One machine fails and we cannot explain it. Where do we ask?**
MCP offers GitHub issues at https://github.com/modelcontextprotocol/modelcontextprotocol/issues and GitHub discussions at https://github.com/modelcontextprotocol/modelcontextprotocol/discussions.

**What should the report contain?**
Provide four things: excerpts from the logs, the configuration files, the steps that reproduce the problem, and details of the environment. For this team, the environment details would name the operating system of the failing machine, and the excerpts would come from that machine's log folder.